**Q: Should we give every developer an agentic coding tool on day one, or run a long pilot first?**

Anthropic recommends neither. Its article "How to scale agentic coding across your engineering organization" says effective rollouts balance speed with learning, and that successful organizations build expertise incrementally while maintaining momentum instead of deploying to everyone at once or creating lengthy pilot phases. It lays out three steps. First, start with super users, a pilot group of developers who already use AI-assisted tools. Second, launch with a hackathon that brings the organization together at a kickoff event. Third, scale through internal expertise, with the pilot group moving into an advisory role as more people use the tools.